An elevator maintenance contractor has skipped the service visits that its agreement with a hotel group requires. The group's counsel wants to put the contractor on notice and give it a chance to fix things before anyone terminates.

That letter is a breach/cure notice. The `/demand-draft` skill in Anthropic's claude-for-legal repository (litigation-legal plugin) has a skeleton for it, used when the team has supplied no example letter, called a seed doc.

The draft opens with the parties and the agreement, identified by effective date and parties. It states the obligation allegedly breached, by contract section and in plain language, then the breach itself with specific facts, dates and available evidence. Next comes the cure: what specifically would cure the breach, and a cure period taken from the contract or otherwise a reasonable one. Consequences of failure to cure follow (termination, damages, specific contract remedies), then preservation of rights and a signature block.